# Code review: a "ten busiest model-days" script in Python

A pull request adds this script, which calls the Usage and Cost Analytics API (beta) through the Python SDK. The job runs with an access token that has the `org:admin` scope.

```python
import anthropic

client = anthropic.Anthropic()

rows = client.beta.organization.analytics.usage.list(
    starting_at="2026-09-01T00:00:00Z",
    ending_at="2026-09-08T00:00:00Z",
    time_bucket_width="1d",
    group_by=["model"],
    limit=10,  # only ten rows
)

for row in rows:
    print(row.starting_at, row.group.model, row.group.workspace_id, row.usage.total_tokens)
```

**Comment 1: the note on `limit` is wrong.** As the loop reads results, the SDK requests further pages by itself, and the `ant` CLI does the same. `limit=10` therefore asks for ten rows per page, and the loop goes on to print every row in the week. To keep ten, leave the loop early:

```python
for i, row in enumerate(rows):
    if i == 10:
        break
    print(row.starting_at, row.group.model, row.usage.total_tokens)
```

**Comment 2: the ordering already suits the goal.** Grouping by `model` with `1d` buckets yields a row for every model and day that has usage, and the largest `total_tokens` comes first. No client-side sort is needed.

**Comment 3: `workspace_id` will be empty.** The `group` object lists every dimension, including `workspace_id`, `api_key_id`, `service_tier`, `actor`, `agent_id` and `session_id`, but a dimension stays `null` unless the request groups by it. This request groups by `model` alone, so the revised loop drops that column.

**Comment 4: check the job's environment.** The runner exports `ANTHROPIC_API_KEY` for another task. When that variable and `ANTHROPIC_AUTH_TOKEN` are both present, the SDK picks the key and the token goes unused. Put the token in `ANTHROPIC_AUTH_TOKEN` and unset `ANTHROPIC_API_KEY` for this job.